Looking up trials on ClinicalTrials.gov is something Claude can do while helping with a clinical trial protocol, and it can read the complete eligibility criteria of every trial it finds there. The addition that gives Claude this search is the Clinical Trials connector. It differs from the PubMed connector, which searches published studies and is optional for protocol drafting, while the Clinical Trials connector is required.